Site managers at a construction company hold the broadest file permission that Lena's server defines, one meant to cover both viewing and editing. They still get refused when saving a drawing. Her check compares strings and demands the exact scope `files:write` in the token.

Lena runs a protected Model Context Protocol (MCP) server over HTTP, so it acts as an OAuth 2.1 resource server that evaluates access tokens. The MCP authorization specification (version 2026-07-28) states that servers MUST account for scope hierarchies when deciding whether a token is sufficient for an operation. A scope hierarchy exists where a broader scope implies narrower ones.

Since her broad file scope implies `files:write`, a token carrying it is sufficient for the save, and an `insufficient_scope` refusal is wrong. Lena replaces the exact match with a check that expands each granted scope into the narrower ones it implies before comparing.